A client looking for the rating, price target and key takeaways finds them on page 1, the earnings summary. Detailed analysis of the results follows on pages 2-3, with key metrics and guidance on pages 4-5. The updated investment thesis occupies pages 6-7, valuation and estimates run across pages 8-10, and pages 11-12 hold an appendix that may be omitted. This is the layout that the earnings-analysis skill in anthropics/financial-services prescribes for an earnings update report.